Ben's agency signs in to Claude for Government with SAML. He wants to fill in and save the OIDC form as a quiet experiment on a Tuesday afternoon, keeping SAML as the fallback.

That plan would switch everybody over. Only one single sign-on protocol is active at a time: the **OIDC** and **SAML** tabs hold two forms, and saving either replaces the other. A saved configuration takes effect immediately and applies to everyone, Ben included.

When he is ready to make the change for real, he should save and then select **Test sign-in**, which checks the connection with his own account while he stays signed in. If single sign-on fails, Primary Owners and tenant administrators can still get in with the emailed sign-in link.